**`path_prefixes` is `None` on a read-only Claude Tag credential in my Python audit script. Does it match every path?**

You can't conclude that. The Claude Tag API (beta, Claude Enterprise only) doesn't reveal which paths a read-only Bundle credential matches. For any credential with `read_only` set to `true`, `path_prefixes` is always `null` in JSON. The SDKs show that as `None` in Python and Rust, `nil` in Ruby and Go, and `Optional.empty()` in Java.

Keep this apart from an empty list, which does match every path. In your audit, record `None` on a read-only credential as "paths unknown", then look up the real paths in claude.ai.